**Q: No Bird account yet. Anything in the Bird plugin for Claude I can try first?**

Yes. Bird's Claude marketplace listing says some of the plugin works before you connect, with no account needed. It names three things you can do that way. You can grade any domain's live email authentication, you can analyze email headers and DMARC reports (reports on email authentication results), and you can search Bird's docs. For example, you could ask Claude to grade your own domain's email authentication before signing up. When you do connect, you sign in with Bird, and Claude gets only the permissions you already hold.